A brewery's cellar assistant describes its tank-reading tool with a helpful touch: the description lists whichever tanks are currently full and ends with the app's version number. The tool's name and count never change, yet Claude Mythos 5.1 keeps losing its earlier reasoning about fermentation schedules.

On the Claude API, Claude Mythos 5.1 has preserved thinking. The `signature` on each `thinking` block records the `tools` as sent, along with the system prompt and earlier messages. Rewriting a description is a re-render, so reasoning after the edit is dropped (`drop_block`) or the request fails (`error`).

Never edit an entry in `tools` during a conversation. Freeze each description and schema text for the conversation's life, and take out anything that varies: a live listing, a version string, a date or a refreshed token. Store the array as sent and replay it. Changing facts such as tank status go in appended messages.